Some Zoom API endpoints have no base OAuth scope listed at all, only a version suffixed `:admin` and another suffixed `:master`. A pair such as `phone:read:list_account_settings:admin` and `phone:read:list_account_settings:master` is typical. In the granular-scopes reference of the Zoom plugin from Anthropic's knowledge-work-plugins repository, this holds for every `phone:` scope in two Zoom Phone groups, the ones headed Accounts and Alerts.